Reviewing a pull request for a library catalog's search helper, a senior developer notices that the prompt follows a pattern a junior colleague took from Anthropic's example-filled course on GitHub. Anthropic's "Prompting best practices" page recommends something different for the same point, and the colleague wants to know which one to trust.

The page wins. The course, in the repository anthropics/prompt-eng-interactive-tutorial, was written for Claude 3 models. Anthropic says to follow "Prompting best practices" wherever the two differ. That page is the living reference for prompting Claude and holds model-specific tuning guidance for Claude's latest models.

The reviewer asks for the conflicting part of the prompt to be changed to match https://platform.claude.com/docs/en/build-with-claude/prompt-engineering/claude-prompting-best-practices. The tutorial still covers prompt engineering fundamentals, so the colleague can keep working through it and check each lesson against the page.